**Q: I dug up an old variant manifest whose `cad_backend` isn't `fusion` or `none`. Surely `trade-study-report` rejects the file as invalid?**

It accepts the file and degrades. The `cad_backend` header field names the CAD tool behind the variants, and the claude-for-manufacturing variant manifest contract covers older manifests that hold a value other than `fusion` or `none`. The `trade-study-report` skill reads the rows as given. It also says that the backend named is not one the plugin supports, so its document references cannot be reopened. A version 2 manifest carrying the second CAD backend, which contract version 3 (2026-10-13) removed from the allowed values, is read this way.